Browsing the curriculum, exploring a topic, fetching and downloading an asset are the actions named by four tools: `browse-curriculum`, `explore-topic`, `fetch` and `download-asset`. Three others, `get-curriculum-model`, `get-changelog` and `get-changelog-latest`, refer by name to the curriculum model and the changelog. All seven belong to the Oak National Academy connector for Claude, which supplies free teaching resources for England's national curriculum.